Before handing Claude a data-processing job to run server-side through the Claude API, compare the job with the resources available. Memory is 5 GiB, disk space is also 5 GiB, and there is a single CPU. Python code runs on version 3.11, alongside a pre-installed set of data science libraries. These figures describe the isolated container behind the code execution tool (`code_execution_20260120`).